**Claude Science is a separate desktop app, right? I'm trying to find where to install it.**

It has been a standalone desktop app, but access is moving from that app into Claude itself. You can use Claude Science at claude.ai/science.

Claude Science is in beta and adds scientific research tools to Claude, such as running analysis code, searching scientific databases, and connecting to remote compute. It is rolling out on Pro, Max, Ultra, Team, and Enterprise plans, and on Team and Enterprise an Owner or Primary Owner must enable it in Organization settings > Claude Science. Anyone who worked in the standalone app can use the Claude Science migration FAQs to bring that work over.